**Q: I assumed Claude for Microsoft 365 Install only produces a manifest file and leaves everything else to me. Is that right?**

No, the manifest is one of three jobs. According to its listing in the Claude marketplace, the Claude for Microsoft 365 Install plugin first of all generates the customized manifest for the Claude Office add-in. It also walks you through Azure admin consent, and it writes per-user config by way of Microsoft Graph extension attributes. All three serve the plugin's stated purpose, which is provisioning direct cloud access for the add-in through Vertex AI, Bedrock, Azure AI Foundry, or an LLM gateway.